A genealogy site turns scanned family letters into searchable summaries with the Claude API. Its import script sleeps two seconds between calls, a figure someone guessed long ago, and nobody knows whether that is too slow or too fast.

The guess is unnecessary, because Claude API responses include headers that show the rate limit being enforced, the current usage and the reset time. The `anthropic-ratelimit-*` headers form four groups: `requests`, `tokens`, `input-tokens` and `output-tokens`. Each group has three members ending in `-limit`, `-remaining` and `-reset`. The requests group, for example, is:

```
anthropic-ratelimit-requests-limit
anthropic-ratelimit-requests-remaining
anthropic-ratelimit-requests-reset
```

The other groups follow the same pattern, as in `anthropic-ratelimit-output-tokens-remaining`. The script can read these values after each call, keep going while plenty remains, and slow down as a `-remaining` value gets close to zero.